**Q: What's the basic rule for supporting below-level ELA students in Anthropic's differentiation skill?**

Rule R4 in the ELA reference of the `k12-lesson-differentiation` skill covers below-level scaffolds, the supports given to students working below proficiency level. Its principle is that scaffolds support thinking without revealing answers. R4 names four kinds of support for Claude to use: sentence supports, graphic organizers, annotation cues and vocabulary supports. It also sets two prohibitions, each marked NEVER: answer-revealing hints and simplified content substitutes. A hint that gives away the answer breaks the rule, and so does replacing the lesson's content with a simplified version.